Understanding a codebase, making edits to its files, running commands and carrying a complex workflow through are all jobs that an autonomous AI agent can take on. When a developer wants to build an agent with these abilities from their own code, the Anthropic product that fits is the Claude Agent SDK, which gives such agents the capabilities of Claude Code.